**Decision Guide: Does MacOS-MCP Fit Your Setup?**

MacOS-MCP is an MCP (Model Context Protocol) server in the Claude marketplace that gives AI agents a way to work with the macOS desktop. Four checks show whether it matches a given project.

**The model.** According to its listing, MacOS-MCP works with any language model. The feature is labeled "Bring Your Own LLM/VLM," referring to large language models and vision-language models. If the agent needs a visual view, the server can optionally provide visual snapshots when needed.

**The kind of automation.** Pre-built tools are included for application control, mouse and keyboard input, scrolling, shell commands and desktop state capture. A project whose needs fall within those five areas has ready-made tools to start from.

**The machine.** All four minimum requirements must be met:

- macOS 12 or higher
- Python 3.11 or higher
- the UV package manager
- Accessibility permissions, granted to the terminal or application that runs the MCP server

A user who cannot grant Accessibility permissions to the program hosting the server does not meet the minimum requirements, even when the macOS and Python versions are recent enough.

**License and footprint.** MacOS-MCP is open source and released under the MIT license. Under the heading "Lightweight and Open Source," the listing presents it as a focused Python package that calls for minimal setup.

A Mac on macOS 12 with Python 3.11 and UV installed, and with Accessibility permissions granted to the terminal running the server, passes the machine check exactly at the stated minimums.